Uncitable values are the eighth and last failure mode in the catalog of Anthropic's clinical-note-extract skill. An uncitable value looks correct but comes with no source span, meaning the verbatim text of the clinical note that it was taken from. The catalog says a reviewer cannot verify such a value without re-reading the whole note, which defeats the purpose of extraction. Rule 5, cite every value, is the rule that prevents it.